**How to build a bootstrap handler for the Claude for Office add-in**

The bootstrap handler is the HTTPS service that gives the Claude for Office add-in per-user config, including MCP servers and skills. These steps follow the `/claude-for-msft-365-install:bootstrap` command from the claude-for-msft-365-install plugin.

1. **Settle the platform and the storage.** The command has Claude ask two things before writing code. One is the target: Lambda + API Gateway, Cloud Function, plain Express or something else. The other is whether per-user config sits inline in the handler, which is fine for a pilot, or is read from a store.

2. **Look at the reference.** A runnable Python/FastAPI handler lives at `examples/python-bootstrap/`. It includes RBAC (role-based access control) for `skills` and `mcp_servers`, and it is there to be copied.

3. **Validate the token.** When the manifest sets `entra_sso=1`, the request carries the user's Entra token, a JWT, and validating it is the security boundary. Verify the signature against Microsoft's JWKS (its published signing keys), check `aud` and `iss` exactly, and take `oid`, the user's stable object ID, for the lookup.

4. **Fill in the lookup.** Mapping a user to config is the customer's business logic. Claude marks the spot instead of guessing, and asks whether the source of truth is DynamoDB, Postgres, a YAML file or something else:

```js
// TODO: look up config for oid
```

5. **Configure CORS on every URL.** The add-in fetches from the browser, so each URL the handler returns needs CORS as well as the handler itself. Presigned skill URLs from a bucket with no CORS config leave skills that never load.